Searching for instruments, screening them, retrieving one by its ID and pulling option contracts each match a tool name in a Claude marketplace plugin: `search_instruments`, `screen_instruments`, `get_instrument_by_id` and `get_option_contracts`, with `get_instruments` alongside them. The plugin that lists these five tools is Clear Street, offered as Clear Street MCP.